Claude's Integrations, which connect apps and tools to Claude, launched on May 1, 2025 with support for 10 popular services. The list was Atlassian's Jira and Confluence, Zapier, Cloudflare, Intercom, Asana, Square, Sentry, PayPal, Linear and Plaid. Anthropic said at the time that more would follow from companies like Stripe, GitLab and Box.